**Targeting a specific workspace from code**

To make one client use a particular workspace whatever the shell has exported, pass the values at construction, since they beat environment variables on the beta client for Claude Models on Google Cloud (Anthropic managed). In Python:

```python
from anthropic import AnthropicGoogleCloud

client = AnthropicGoogleCloud(
    project="my-project-id",
    workspace_id="wrkspc_01AbCdEf23GhIj",
)
```

The workspace option is `workspaceId` in TypeScript and PHP, `WorkspaceID` in Go, `.workspaceId()` in Java, `.workspace_id()` in Rust and `GoogleCloudClientOptions.WorkspaceId` in C#. The project option is `Project` in Go, `.project()` in Java and Rust, and `GoogleCloudClientOptions.Project` in C#.